Each entry of a `predefined_agents` list in the Anthropic Terraform provider's `anthropic_beta_agent` resource offers two optional nested attributes, `agent` and `self`. This holds for the list under `multiagent.multiagent_20261001.subagents.enabled` and for the one under `multiagent.multiagent_20261001.workflows.enabled`. A warning applies to `self`: if such an entry is replaced with another agent outside Terraform, the plan does not show the change. The example's `researcher` is another `anthropic_beta_agent` resource.

```terraform
predefined_agents = [
  { agent = { id = anthropic_beta_agent.researcher.id } },
  { self = {} },
]
```